**Our penetration testers work in a third-party product all day. Their exemption coverage for the Cyber Verification Program just carries into that tool, no?**

Not when the tool sends its requests from the vendor's account. A data retention exemption is Anthropic's authorization for your organization to use Claude Fable or Claude Mythos models under Legacy ZDR. At this time, for the Cyber Verification Program, it doesn't cover requests that a third-party product sends from its vendor's account.

Who is using the product doesn't change this. The limit holds even when your own staff are the users, as with a coding tool. So find out which account the product's requests come from, and bring questions about your exemption's coverage to your Anthropic account team.